An environment variable credential in the Anthropic Terraform provider can have its secret substituted for a placeholder in a request header value or in the request body of an outbound request. Setting `header = true` makes `body` default to `false`, and setting `body = true` makes `header` default to `false`. These two booleans are nested in `auth.environment_variable.injection_location` of the `anthropic_beta_vault_credential` resource. With the setting below, `header` takes its default of `false`:

```terraform
injection_location = {
  body = true
}
```